**Giving a Helm MCP tunnel install its new setup token**

To hand a new setup token to a Claude Enterprise MCP tunnel on Helm, delete the old Secret and create one from the pasted value. First note which credential the old one contained if it was the wrong one.

```bash
kubectl -n mcp-tunnel delete secret tunnel-setup --ignore-not-found
(
  printf 'Setup token: '; read -rs TOKEN; echo
  [ -n "$TOKEN" ] && printf %s "$TOKEN" |
    kubectl -n mcp-tunnel create secret generic tunnel-setup \
      --from-file=setup-token=/dev/stdin
)
```

The token lands in the `setup-token` key of the Secret named `tunnel-setup`, and `kubectl` confirms with `secret/tunnel-setup created`. These commands assume the install name `mcp-tunnel` and, for research preview tunnels, release 3.0.0 or later.